**Q: Can I raise effort for one hard step of a Claude conversation without paying to re-cache the history?**

On supported models, such as Claude Opus 5.6 or Claude Fable 5.2, you can. Changing the top-level `effort` between Claude API requests invalidates the messages cache. The alternative is to add a system message to `messages[]` with empty content and an `output_config` holding the new effort value, in place of the `...` here:

```
{"role": "system", "content": [], "output_config": {"effort": ...}}
```

Because this message sits after the cached prefix, the earlier conversation stays cached. It is a beta feature, so the request must carry the header `mid-conversation-output-config-2026-07-01`. Only some models accept it, and on Claude Haiku 5.5 it works only with thinking on.